A self-hosted sandbox in Claude Managed Agents (beta) runs the agent's bash and file tools on your own infrastructure, and it fits three needs. The first is working on data that can't leave your network; what a tool returns to the model still reaches the Managed Agents service. The second is reaching internal services that aren't publicly routable. The third is running under your organization's own compliance and audit controls, on hosts that you configure, log, and audit.